The remaining queries of an escalated `/math-proof:siege` wave (math-proof plugin), beyond the three closing copies, also target the missing statement, the chain's one unproved step. Each is self-contained and is either another byte-for-byte copy of the closing task or genuinely different from it. The different kinds are a named approach absent from 'Tried so far', a listed approach continued from its spliced-in partial result, the hardest single step of the judge's sketch posed as a self-contained claim, or an obstruction a result file raised, to overcome or sharpen into a counterexample.